**Briefing: Record Keeping in Protocols Drafted with the Clinical-Trial-Protocol Skill**

This briefing summarizes what the clinical-trial-protocol skill in Anthropic's anthropics/life-sciences repository says about creating, protecting, auditing and retaining study records.

**Source documents.** These are the original records of clinical findings, observations or activities, for example progress notes, medical records, ECG printouts, device interrogation reports, and lab or imaging reports. They must be recorded at the time of the event, be the first recording of the information, and be legible, accurate and complete. The person performing or recording the procedure signs and dates them, and the subject ID makes them traceable to the participant.

**Security.** Electronic data sit on secure, password-protected servers and are encrypted in storage and in transmission. Access is role-based, with unique user IDs. Audit trails are 21 CFR Part 11 compliant and log every entry, modification and deletion with user ID and timestamp. Automated backups run regularly, and there is a disaster recovery plan. Physical records go in locked cabinets open only to authorized site personnel.

**Audits and training.** The sponsor's quality assurance department audits sites periodically, and the FDA may inspect for cause or routinely, so sites maintain inspection-ready files. Training is required on sponsor and site standard operating procedures. It also covers the protocol, the electronic case report form, ICH-GCP for all staff, and intervention administration, particularly for devices. Investigators and coordinators attend the site initiation meeting.

**Retention.** The sponsor sets the exact period, which the skill describes as typically 15-25 years. The skill cites 2 years after the investigation is terminated or concluded for devices (21 CFR 812.140), and 2 years after marketing application approval or after the IND (investigational new drug application) is closed for drugs (21 CFR 312.62). For ICH-GCP it gives at least 2 years after the last marketing application approval, or longer per local regulations.